A lab technician installed the standard Claude Desktop on third-party (3P) package on a workstation in an isolated research network and wonders what the app still needs from outside. Standard installs of Claude Desktop on 3P fetch two components from `downloads.claude.ai`: the VM workspace bundle and the Claude CLI binary. A network that blocks that host leaves the app without them.

The offline installer solves this by shipping both components inside the package. They are verified against checksums compiled into the application, so sessions can start without any connection to Anthropic. The trade-off is size: offline installers are much larger than standard ones, which is worth allowing for when the technician carries the file across the network boundary.